**Limiting which local folders users can attach in Claude Desktop**

An administrator on Claude for Government may want only certain local folders to be attachable. The result is that Claude Desktop turns away any other folder, whether a user selects it in the workspace picker, Claude requests it mid-session, or Claude's file tools try to use it. Listed folders are open to both reading and writing by those file tools in Cowork. The control is Allowed workspace folders, found on the Config page.